`tempfile.mkstemp(dir=credentials_dir)` opens the mode `0600` temporary file in `write_credentials_file(config_dir, profile, token, expires_at)`, the Python function that saves a Linked billing customer's OAuth access token (Claude Platform OAuth, beta). The function must run in the sandbox as the agent's user. Its body makes the directory, dumps the JSON, and swaps the file in:

```python
credentials_dir = config_dir / "credentials"
credentials_dir.mkdir(mode=0o700, parents=True, exist_ok=True)
body = {"type": "oauth_token", "access_token": token, "expires_at": expires_at}
handle, temporary_path = tempfile.mkstemp(dir=credentials_dir)  # mode 0600
with os.fdopen(handle, "w") as temporary_file:
    json.dump(body, temporary_file)
os.replace(temporary_path, credentials_dir / f"{profile}.json")
```